**Which tools does the Pinecone MCP server expose through the Claude Code plugin?**

There are seven. The Pinecone plugin for Claude Code gives access to the Pinecone MCP server, which lets Claude create indexes, describe them, upsert records to them and query them. The tool names are:

- `list-indexes`
- `describe-index`
- `describe-index-stats`
- `search-records`
- `create-index-for-model`
- `upsert-records`
- `rerank-documents`

Access is therefore not limited to reading. Alongside the tools for listing, describing and searching, the set includes `create-index-for-model` and `upsert-records`, which cover creating an index and writing records to it in the Pinecone vector database.